Thirty minutes of manual research used to go into preparing for a sales call at Anthropic; the company says this prep now runs in the background while the rep is on the previous call. It also says a morning briefing organizes the day in about two minutes. Call prep, which gathers full account context into one brief, and the briefing are two of five skills modeled on the team's best sellers. The others are post-call follow-up (drafting the email, updating the opportunity), competitive intelligence, and asset creation for custom collateral on demand. Together they make up the Claude Cowork sales plugin.